`time_bucket_width="1d"` combined with `group_by=["model"]` turns a Python SDK query to the Usage and Cost Analytics API (beta) into a daily, per-model token report:

```python
client = anthropic.Anthropic()

rows = client.beta.organization.analytics.usage.list(
    starting_at="2026-09-01T00:00:00Z",
    ending_at="2026-09-08T00:00:00Z",
    time_bucket_width="1d",
    group_by=["model"],
    limit=10,
)

for row in rows:
    print(f"{row.starting_at} {row.group.model}: {row.usage.total_tokens}")
```

Every model and day that has usage yields one row. The rows aren't in date order: the one with the largest `total_tokens` comes first.